**Q: Which models are safe picks for advisor setups if the same code has to run on the Claude API and on Claude Platform on AWS?**

Fifteen models are listed for the beta advisor feature on both platforms:

- Claude Fable 5.2, 5.1 and 5
- Claude Opus 5.6, 5.5, 5, 4.8, 4.7 and 4.6
- Claude Sonnet 5.6, 5.5, 5 and 4.6
- Claude Haiku 5.5 and 4.5

Within each platform, the Messages API and Claude Managed Agents list exactly the same models. The Claude API adds Mythos models, which AWS doesn't list.

The executor (the model doing the task) and the advisor must still form a valid pair, or the API returns `400 invalid_request_error`. Covered Models such as Opus 5.6 need 30-day retention unless your organization qualifies to use them with zero data retention.